A maintenance work order and a production work order are different records. For that reason, nonconformance reports in Anthropic's claude-for-manufacturing plugin never use the field name `work_order`. The plugin's NCR contract, which defines the report that `ncr-writeup` emits and `root-cause-capa` consumes, calls the production work order field `production_wo` instead, with a companion field `production_wo_verbatim`.